**I've just set up my first self-hosted sandbox. Is there a simple way to prove the agent's commands ran on my machine and not in Anthropic's cloud?**

Have the agent leave evidence that identifies the machine. In a Claude Managed Agents (beta) session that targets your self-hosted environment, send this task:

```text
Write the output of "uname -a" to hello.txt in your working directory.
```

Then read the file on the host that runs your worker, the process that executes tool calls. If you started `ant beta:worker poll` with `--workdir /workspace` on Linux or `--workdir ~/workspace` on macOS, use:

```bash
# Linux
cat /workspace/hello.txt

# macOS
cat ~/workspace/hello.txt
```

When the contents describe your own host's kernel, the tool calls were executed on that host.